**Why edits are missing after a session comes back**

Commits and changes that were never pushed can be absent when someone returns to a session in a Claude Code self-hosted environment (public beta on Team and Enterprise plans). The repository the session now sees is a new clone taken from the starting branch, not the copy where that work was done. The cause is a resume on a fresh runner, which happens, for instance, when a released session picks up at its user's next message.